**I assumed every Claude API call should stream. Why would a ticket classifier set `stream=False`?**

Streaming isn't needed for this job. Anthropic's Python ticket routing example asks Claude Haiku 5.5 for a summary in `<summary>` tags and a label in `<intent>` tags, then parses the whole response at once to extract both. Because the parsing step works on the complete text, the call doesn't stream:

```python
message = client.messages.create(
    model="claude-haiku-5-5",
    max_tokens=2048,
    output_config={"effort": "low"},
    messages=[{"role": "user", "content": classification_prompt}],
    stream=False,
)
```

In this snippet, `client` is an `anthropic.Anthropic()` instance and `classification_prompt` is the prompt string with the ticket inside it. Once the call returns, regular expressions pull the summary and the intent from the finished response.